`files.Paginate()` iterates over the output files that `client.Beta.Files.List` reports for a Claude Managed Agents session (beta) in the C# SDK, and the set may be incomplete at first. Files can take a few seconds to be listed after the session goes idle. If an expected file is missing, repeat the listing request:

```csharp
var files = await client.Beta.Files.List(new() { ScopeID = session.ID, Betas = ["managed-agents-2026-04-01"] });
```

The files concerned are those that the agent wrote to `/mnt/session/outputs/`.